**The `sandbox_egress_restricted` error code on List Tunnels**

`sandbox_egress_restricted` is an error code that `GET /v1/organizations/tunnels`, the Anthropic Admin API endpoint for listing MCP tunnels, can return with HTTP status 403. The code is the value of `error.details.error_code` in the response body. The endpoint can also return the general HTTP errors of the Claude API. It is deprecated, superseded by `/v1/tunnels` on the Claude API, and will be removed after a migration window.